The `$/run` and `spend` columns of the `/claude-api hillclimb` status table report what the eval rounds on a Claude-powered app cost, and both come from `cost_usd`. There are two ways to obtain that value. When the full report viewer is on disk, the viewer derives it. When it is absent, `cost_usd` is computed from the result rows, taking each row's `model` × `usage`.